/policy-monitor is a skill in the ai-governance-legal plugin of Anthropic's claude-for-legal repository. It crawls the folder where completed AI impact assessments (AIAs), triage results and vendor AI reviews are saved, in order to detect when practice has drifted ahead of the written AI policy. If outputs aren't saved anywhere yet, the skill still works in direct-query mode, answering questions like "we want to start doing X, does our AI policy cover it?" The crawl sweep, however, has nothing to scan until the team starts saving outputs.